**A quick check from the terminal**

Kenji is a site reliability engineer at a Claude Enterprise customer. During a handover he wants to see a plugin marketplace's current record right away, without writing a program or installing a library.

A single curl command against Get Plugin Marketplace, in the Claude API's Plugins API, does it:

```bash
curl https://api.anthropic.com/v1/organizations/plugin_marketplaces/$MARKETPLACE_ID \
    -H 'anthropic-version: 2026-10-21' \
    -H "Authorization: Bearer $ANTHROPIC_API_KEY"
```

He sets `MARKETPLACE_ID` to the marketplace's ID, which begins with `marketplace_`. `ANTHROPIC_API_KEY` holds an accepted credential: an Admin API key with `read:plugins` or `read:org_audit`, or a Compliance Access Key with `read:compliance_org_data` while the Compliance API is enabled. The key travels as a bearer token in the `Authorization` header. Since the command sends no `anthropic-beta` header, the `anthropic-version` header has to stay.